A script that parses Claude Code's JSON plugin validation report can find nothing on stdout at all. This happens when the validator itself fails, as with an unreadable path: no report is written and the error message goes to stderr. The condition is exit code `2` of `claude plugin validate --json`, where the `--json` flag needs v2.1.259 or later. The verdict line tied to that exit code is `Unexpected error during validation: <reason>`.